The plugin-dev agent triggering guide (`triggering-examples.md`, in the agent-development skill of the anthropics/claude-plugins-official repository) closes with a one-sentence conclusion: "Reliable triggering comes from prose descriptions of the situations an agent should respond to." Triggering here means a Claude Code plugin agent being dispatched, and the descriptions are written in its `description:` field and its "When to invoke" body section.